**The condition behind `evaluated_permission`**

`evaluated_permission` is included on `agent.custom_tool_use` events, the events for custom tool calls, only under one condition in Claude Managed Agents on Amazon Bedrock (beta). At least one custom tool must have a `permission_policy`. If no custom tool has one, the events arrive without the field. The SDK spellings of both names are:

| Name | Java, PHP | C#, Go |
| --- | --- | --- |
| `permission_policy` | `permissionPolicy` | `PermissionPolicy` |
| `evaluated_permission` | `evaluatedPermission` | `EvaluatedPermission` |